Claude Tag tokens are outside the scope of workload authorization grants, the short-lived JWTs that identify agents in Claude Managed Agents (beta, by request). Their format is different, so they don't pass the checks that an authorization server runs on a Managed Agents grant. An operator who also wants to accept tokens from Claude Tag should follow the separate "Connect an authorization server" guide at https://claude.com/docs/claude-tag/admins/federated-access/authorization-server.